Suppose a team called Engineering becomes Platform Engineering and its directly created Claude Enterprise group (`source_type: "direct"`) should match. The Admin API's group update handles this rename, and nothing else: no field other than `name` can be altered with it. Using an Enterprise Admin API key that has `write:rbac_groups`, send the new name to `POST /v1/organizations/rbac_groups/{rbac_group_id}`. In Python, pass the group ID first and the name as a keyword:

```python
client = anthropic.Anthropic()

renamed = client.beta.organization.rbac_groups.update(
    "rbac_group_01UvWxYzAbCdEfGhIjKlMn", name="Platform Engineering"
)
print(renamed.id, renamed.name)
```